**Telling several tunnels apart**

With several MCP tunnels in the Claude Console, people distinguish them by a label that appears in the list, on each detail page, and in the picker used to choose MCP servers for an agent. That label cannot be left blank. It is the name entered after clicking **New tunnel**, in the dialog box titled **Create tunnel**. Confirming with the button of the same name provisions the tunnel and brings up its detail page. The feature is a research preview on Claude Platform.